**Q: Finance asked me what we'd save by batching requests and caching prompts on the Claude API. Base token prices are easy to find, but where are those two numbers?**

Both are on the Claude Platform Pricing page, https://platform.claude.com/docs/en/about-claude/pricing. It is the full price list, and it includes batch discounts and prompt caching rates.

For a first estimate: Batch API requests are 50% off. Cache reads need more care, because their price differs by model and no single figure fits all of them. Claude Sonnet 5.5, for example, charges $0.10 per million tokens for a cache read, which is 5% of its $2 base input price, while Claude Fable 5.2 reads cost 2.5% of base input. Take the rate for each model you run from the Pricing page.